An engineer at a subscription box company wants to speed up the code that charges customers. His manager will approve the change only with numbers showing it is faster and tests showing it stays that way.

Anthropic's article "Optimize code performance quickly" (October 6, 2025) says Claude Code, its agentic terminal coding tool, supports this. Once it identifies bottlenecks, it automatically creates a step-by-step workflow to generate tests, validate improvements and prevent regressions, meaning the return of problems that were already fixed. The article's example prompt matches his task:

```
> Optimize this payment processing function and benchmark results
```

According to the article, Claude Code identifies inefficient algorithms, suggests optimized implementations and can write benchmark code, which he can use to measure the improvement for his manager.